**Q: I track housing markets more than individual houses. Does Cotality's server for Claude have anything for prices and trends, maybe rentals too?**

Look at the tools with the `pr-` prefix. Cotality's MCP server in the Claude marketplace lists five of them:

```
pr-get_home_price_index
pr-get_home_price_index_forecast
pr-get_listing_trends
pr-get_market_trends
pr-get_rental_trends
```

Two concern the home price index, one for the index itself and one for its forecast. The other three are named for listing trends, market trends and rental trends, so rentals are included. This group lines up with one of the example uses that Cotality gives for the server, which is checking home price trends and forecasts for a given market inside Claude.